Will the machine serve another session? That question settles cleanup after a self-hosted worker in Claude Managed Agents (beta) is killed without running its teardown. If the sandbox existed for one session and gets thrown away, there is nothing to do. If the host keeps running and a later session will attach the same memory store, you must first delete the directory the killed worker left under `/mnt/memory/`.